The Mail reference file in the Zoom plugin's rest-api skill, `references/mail.md`, is meant for endpoint discovery and inventory of the Zoom Mail API. Its methods and paths are generated from the `paths` object of the official Zoom API Hub. The file directs readers to `../examples/` for orchestration patterns and warns that this folder is not canonical for path names. The Zoom plugin is a partner-built Claude plugin in Anthropic's knowledge-work-plugins repository.